Scheduled tasks are Claude Code's way of running prompts on a recurring schedule. You set a schedule by picking a frequency, and that schedule is what triggers the work. Claude can run these tasks in the CLI, in Desktop or in the cloud. They are one of several ways to get work done while you are away from your terminal.